Someone who moves between AI tools and wants projects, decisions, preferences, and progress to carry over needs a memory that more than one tool can use. The XMemo plugin in the Claude marketplace is offered for this purpose: its listing says Claude gets a user-owned memory that it shares with the user's other AI tools. The phrase the listing uses for XMemo is "the Memory OS for AI agents."